The word `openTelemetry` shows up in two places in the Anthropic PHP SDK, and each place has its own reach. As a named argument of `new Client(...)`, it configures OpenTelemetry tracing for that client. As a key inside the `requestOptions` argument of a method call, it configures that one call.

```php
use Anthropic\Client;

// Per client
$client = new Client(
    openTelemetry: ['traces' => ['contentMode' => 'content']],
);

// Per call
$message = $client->messages->create(
    maxTokens: 1024,
    messages: [['role' => 'user', 'content' => 'Hello, Claude']],
    model: 'claude-opus-5-6',
    requestOptions: ['openTelemetry' => ['conversationId' => 'conv_42']],
);
```